`status` and `previous_status` give the after and before views of a security control attestation in the Claude Compliance API activity `org_security_control_attestation_updated`, returned by `GET /v1/compliance/activities`. `status` is the attested status, and it is absent when the attestation was cleared. `previous_status` is the status before the change, and it is absent when `action` is "attested". Both fields are optional and nullable.